`/claude-api prompt-audit` is a Claude Code command, part of the claude-api skill, that looks for prompting anti-patterns. Anthropic tested it during a migration from Opus 4.8 to Opus 5.5 on a customer support benchmark, running it once on each of six prompts that had one planted anti-pattern apiece.

```
/claude-api prompt-audit
```

The audit removed the anti-patterns. According to Anthropic, cost fell by an additional 9% beyond the saving from the model change, because extra tool calls and duplicated reasoning were eliminated, and accuracy rose by around 2 percentage points.